**Starting a Claude Code cloud session**

A Claude Code cloud session is a Claude Code session that runs on Anthropic-managed cloud infrastructure. Anthropic lists four ways to start one: at claude.ai/code, from the Code tab in the Claude mobile app, from the desktop app, or with this command:

```
claude --cloud
```

These entry points appear in the Claude changelog entry that announced the general availability of cloud sessions.